**Q: Has anyone who served as a Claude Ambassador in Anthropic's campus program said what it was like?**

Zain Mirza of LSE gave a testimonial about Anthropic's Claude campus program, saying: "Being a Claude Ambassador has been one of the most rewarding parts of my university experience—from planning packed-out AI events to giving direct feedback to the team to shape the future of education." Mirza also described personal gains from the role, including building amazing friendships and growing their network threefold. In Mirza's words, the role brought "the chance to work alongside arguably the most exciting company in the world."